Code that should wrap every Claude API request, such as logging, can be written once and attached to the client rather than repeated at each call. The beta Anthropic Rust SDK calls this middleware. An async closure receives the request and a `next` value, passes the request along, handles the response, and returns it. `middleware::from_fn()` turns the closure into middleware, and `middleware()` on `ClientBuilder` installs it:

```rust
let log = middleware::from_fn(async |request, next| {
    let response = next.run(request).await?;
    println!("{}", response.status());
    Ok(response)
});
let client = ClientBuilder::from_env().middleware(log).build()?;
```